The `export` command for `ANTHROPIC_API_KEY` has a limited reach: it covers the current shell session and nothing beyond it.

```bash
export ANTHROPIC_API_KEY="sk-ant-..."
```

Within that session, the Claude SDK and the CLI read the variable and use the Developer API key in it, which is the secret for calling the Claude API. Two cases need a different setup from this command: having the variable defined in every new shell, and defining it on Windows. Both are covered under CLI authentication options for Claude Platform.